**Testing an MCP tunnel from end to end**

Verifying a Claude Enterprise MCP tunnel takes a real tool call made by someone in your organization. That person asks Claude in claude.ai to use a tool from the connector of a tunneled MCP server. Sign-in has to happen first: the member opens their connector settings in claude.ai, finds the connector there and clicks **Connect**.